Customers of an auto repair shop sometimes receive a text message with no usable estimate in it. The shop's assistant looks up parts and labor through custom functions, and its code sends whatever Claude last wrote the moment the lookups end.

That code treats leaving the loop as proof of success. In the Claude API, the client tool loop continues while `stop_reason` is `"tool_use"` and exits on any other value, such as `"end_turn"`, `"max_tokens"`, `"stop_sequence"` or `"refusal"`. An exit covers two different cases: Claude produced a final answer, or it stopped for another reason that the application should handle.

The developer adds a check after the loop. Before any message goes out, the code reads the final `stop_reason`, sends the estimate when Claude finished its answer, and routes the other cases to separate handling.